Jun, a cloud administrator, is decommissioning a GitHub automation in which Claude reached its models through the company's AWS account. He has deleted the workflow files, yet the repository's settings still show leftovers he doesn't recognize.

When the Claude Code GitHub Action, which runs Claude Code in GitHub workflows, was configured with a cloud provider, uninstalling it takes extra cleanup beyond the usual workflow files and secrets. Two more things need to go:

- **Provider secrets**, such as `AWS_ROLE_TO_ASSUME`, the `GCP_*` secrets, or the `AZURE_*` secrets.
- **The custom GitHub App**, which is uninstalled along with its `APP_ID` and `APP_PRIVATE_KEY` secrets.

For his AWS setup, Jun deletes `AWS_ROLE_TO_ASSUME`, uninstalls the custom GitHub App, and removes `APP_ID` and `APP_PRIVATE_KEY`. A colleague on Google Cloud would delete the `GCP_*` secrets, and one on Azure the `AZURE_*` secrets.